Kwame, a product manager with some coding experience, opens a sample research-chat project and asks Claude to help him get it working. He wonders what order Claude is meant to follow.

The `CLAUDE.md` file of the Chat SDK × Claude Managed Agents quickstart (anthropics/claude-quickstarts) sets three steps for setup or debugging requests. Claude is told first to invoke the `/claude-api` skill, which loads the full Managed Agents API reference, and to treat it as the source of truth for any SDK call it writes or edits: "Don't guess field names." Second, it reads `./skill.md` and walks the user through it step by step. Only after the base bot works does it offer extensions, asking which ones Kwame wants and then editing `setup/agent-config.ts`, `setup/create-agent.ts` and/or `src/managed-agents.ts`.